Trailing 12 months is the fallback period for recent capital calls and distributions when Claude cannot tell whether an earlier brief exists for the client. It is also the default for a first brief, while later briefs look back to the previous one. In the unclear case the brief gets written anyway, with the window disclosed beside the activity and the question left for the advisor at the close. These lookback rules belong to the `/alts-brief` skill of Anthropic's Claude for Financial Advisors plugin.